**Q: I noticed the research analyst in the Chat SDK × Managed Agents quickstart is told not to use headings, tables or code fences. That's because the chat window can't display them, isn't it?**

A: No, rendering is not the reason. Those elements would not break: on web, markdown passes through and `web/app.tsx` renders it with `react-markdown`. The analyst's system prompt bans headings, tables and code fences as a matter of style. Its output appears in a chat bubble, and the quickstart (`managed-agents/chat-sdk` in `anthropics/claude-quickstarts`) wants the analyst to "read like a colleague texting, not a report generator."